**The connector URL for a tunneled MCP server**

A custom connector in claude.ai exposes an MCP server that sits behind a Claude Enterprise MCP tunnel, and every server needs one. Its URL has three parts: the route name, the tunnel domain shown on the tunnel's page, and the server's path.

```
https://docs.abc123.tunnel.anthropic.com/mcp
```

Here `docs` is the route, `abc123.tunnel.anthropic.com` is the domain and `/mcp` is the path. When you add another install of an existing tunnel, skip any server that has a connector already.